The Claude Academy course "Introduction to Claude Cowork" requires a paid Claude plan: Pro, Max, Team, or Enterprise. The lessons that work on folders on the learner's computer also need the Claude desktop app. Cowork, the subject of the course, is Claude working directly with a person's files, folders, and apps to produce real outputs.